A support team that sends customers answers written by a supported Claude model might worry that marked text will be worse text. The mark does not alter the meaning of an answer, does not lower its quality, and does not change its readability. It also contributes no tokens or hidden characters. What those answers carry, with all three properties intact, is Anthropic's text watermark, which is found in text that supported Claude models generate.